**Q: 100,000 cached tokens on Claude Opus 5.5, refused, retried on Claude Opus 4.8. What do those tokens cost with and without the credit token?**

Assuming the prompt has the same count on Claude Opus 4.8, they cost $0.625 without the token and $0.05 with it, in USD.

- **Without the token:** the 100,000 tokens are billed as 5-minute cache writes at $6.25 per million, which comes to $0.625.
- **With the token:** they are billed as cache reads at $0.50 per million, which comes to $0.05.

The token comes from fallback credit, a Claude Platform beta (header `fallback-credit-2026-07-01`) for retrying refused requests on another model. These figures cover only the cached tokens, and the rest of the retry is billed at the usual model prices. Other fallback models have their own cache read prices.